The Claude Mythos 5 model ID depends on the platform, with Amazon Bedrock as the single exception to the common form:

| Platform | Model ID |
| :---- | :---- |
| Claude API | `claude-mythos-5` |
| Microsoft Foundry | `claude-mythos-5` |
| Claude Models on Google Cloud (Google managed) | `claude-mythos-5` |
| Claude Models on Google Cloud (Anthropic managed) | `claude-mythos-5` |
| Amazon Bedrock | `anthropic.claude-mythos-5` |

The model is available only to organizations verified through Anthropic's verification programs.